A developer at a travel agency has put a time limit on calls to a slow booking backend. When the limit hits, she wants the model calling her tool to read something it can act on.

The mcp-builder skill in Anthropic's anthropics/skills repository shows how in its MCP TypeScript SDK v2 example server. It wraps `fetch` in a `try` block and recognizes a timeout by the error's class and name:

```typescript
} catch (error) {
  if (error instanceof DOMException && error.name === "TimeoutError") {
    throw new Error("The Example API did not respond within 30 seconds. Try again, or narrow the query.");
  }
  throw error;
}
```

A timeout is replaced with a readable error that states the 30-second wait and offers two ways forward: try again, or narrow the query. This matters because a thrown error's message becomes the tool result's text. Any other fetch error is rethrown unchanged.